**How to complete "Now find your own loops"**

"Now find your own loops" is Part II of the exercises in "The 4D Framework", a lesson in Claude Academy's AI Fluency for Creative Work course. It asks you to locate the Two Nested Loops of Anthropic's 4D Framework in work that you have done yourself. The inner loop is made of the competencies Description and Discernment, and the outer loop is made of Delegation and Diligence.

1. **Pick a collaboration.** Your partner can be an AI system or a human, such as an editor, printer, contractor or co-writer. You can also pick one of each.
2. **Trace the inner loop.** Find the places where you describe what you want, evaluate what comes back, and refine. Then identify where that loop breaks down.
3. **Locate the outer loop.** Work out where it operates in this collaboration.
4. **Relate the two.** Consider how the inner and outer loops interact in your practice.
5. **Compare, if you chose both kinds of partner.** Ask what the human collaborator did that you had to do yourself in the AI collaboration. This question applies only when you are setting a human collaboration beside an AI one.

Once the exercise is done, the lesson's reflection returns to the same collaboration with one question: which of the two loops runs more deliberately, and which runs mostly on instinct? Your answers to steps 2 and 3 give you material to draw on.